A manufacturing software team has Claude Opus 4.8 diagnose production line faults from logs. The diagnoses skip steps and settle on surface causes. The developer's workaround has been to keep adding paragraphs to the prompt that beg the model to dig deeper.

A better first move is the effort parameter, which sets how much intelligence Claude applies relative to token spend. When Claude Opus 4.8 reasons shallowly on complex problems, raise effort to `high` or `xhigh` instead of prompting around the symptom. The model respects effort levels strictly, especially at the low end.

The same order applies if this team runs its hard workload at `medium` and sees under-thinking: raising effort is the first lever. Prompting still has a place. When the team needs finer control over thinking than the effort level gives, it can prompt for that directly.